**How to rename or retire a plugin in a Claude Code marketplace**

A Claude Code marketplace lists its plugins in the `plugins` array of `marketplace.json`. Two optional top-level fields, `renames` and `forceRemoveDeletedPlugins`, deal with plugins that change name or leave that list.

1. **Pick a valid new name.** An entry's `name` can use letters, digits, `.`, `_`, and `-`, and its first character has to be a letter or digit. Claude Code can't install a plugin with any other name.
2. **Edit the entry.** The entry's `name` is the part users type before `@` at install time. That holds even when the plugin's own manifest, `plugin.json`, declares a different `name`, so changing `plugin.json` alone doesn't change what users type.
3. **Record the change in `renames`.** This object maps each former plugin `name` to the current one. For a plugin you removed, the value is `null`.
4. **Decide about existing installs.** Set the boolean `forceRemoveDeletedPlugins` to `true` if a plugin deleted from `plugins` should be uninstalled on users' machines. The uninstall has exceptions, so don't count on it covering every case.
5. **Run `claude plugin validate <path>`.** It fails an entry name that breaks the character rules.

This file renames `lint` to `code-lint` and retires `old-deploy`:

```json
{
  "name": "acme-tools",
  "owner": { "name": "Acme Platform Team" },
  "forceRemoveDeletedPlugins": true,
  "renames": {
    "lint": "code-lint",
    "old-deploy": null
  },
  "plugins": [
    { "name": "code-lint", "source": "./plugins/code-lint" }
  ]
}
```

Users now install the linter as `code-lint@acme-tools`.